**Laser cutter jobs that must be well formed**

Members of a makerspace describe a cut in plain words, and Claude submits it through a `queue_job` tool with material, thickness and speed fields. The developer used to compel that call with `tool_choice: {"type": "tool", "name": "queue_job"}`. Her new Claude model doesn't support forced tool use and returns a 400, so she has begun hand-writing repairs for malformed inputs.

The Claude API covers her two needs separately, both with `tool_choice` set to `auto`. Strict tool use is the feature that keeps tool inputs valid against the tool's schema. To steer Claude to the tool, she asks for it in a `user` message:

```json
{"role": "user", "content": "Use queue_job to submit this cut: 3 mm birch plywood, two coasters."}
```

A request in a message is not a forced call, so her code should check that Claude called `queue_job` before telling the member that the job is queued.